**An old tutorial taught me that every Claude credential goes in `x-api-key`. I'm starting a fresh project, so should I still standardize on that header?**

Standardize on `Authorization` instead. On the Claude API, `x-api-key` is a legacy fallback for `Authorization`, and it is not required. It is also the narrower of the two: it holds a Developer API key and nothing else, and access tokens must not be placed in it.

`Authorization` works with either kind of credential:

```
Authorization: Bearer <token>
```

Here `<token>` can be an access token or a Developer API key. A project built on this header can begin with a Developer API key and later use access tokens, such as those obtained through CLI sign-in or Workload Identity Federation, while sending the same header.